**Q: I've kept everything about my thesis open, and I can't name my next experiment. I suspect the parameter fixation skill would treat that as a red flag. Am I reading it correctly?**

You are. Having no clear next experimental step is one of four warning signs of an under-constrained project in the Parameter Fixation Strategy skill, part of Anthropic's bio-research plugin. Under-constrained means that too few of the project's defining choices are fixed, or that they are vague.

The other three signs are an incredibly broad project statement, the kind that begins "impactful work in...", feeling paralyzed about where to start, and avoiding commitment because the options seem infinite. The skill's core advice is to fix one meaningful constraint and let the others float.